# How to check whether another program is using a developer's gateway token

After a developer signs in to a Claude apps gateway, a program other than Claude Code might make requests with that developer's gateway token. The evidence is in the gateway's `inference` audit events, which are single-line JSON records written to stderr. They are available whatever `CLAUDE_GATEWAY_LOG_LEVEL` is set to (`debug`, `info`, `warn` or `error`, defaulting to `info`), because that variable controls only the operational log.

1. **Confirm the server version.** The `user_agent` check needs Claude Code v2.1.340 or later on the gateway server.
2. **Collect the developer's `inference` events** from your log aggregator.
3. **Read `user_agent`.** Claude Code and Claude Desktop send a value that begins with `claude-cli/` or has `Claude/` somewhere in it. A value matching neither pattern points to a different program.
4. **Do not stop at a matching value.** Another program can send exactly what Claude Code sends, and the gateway has no way to verify which program is signing in.
5. **Compare `client_ip`** with the addresses this developer normally uses. An unusual address is a second indicator.
6. **Search for `request_id_from_client` equal to `true`.** For requests from Claude Code and Claude Desktop the gateway itself generates the request ID, so `true` suggests some other client.

When you want to block such programs and not only find them, turn on the gateway's `require_loaded_settings` setting. It rejects most other programs, which means some can still get through, and the three fields above remain worth reviewing after you enable it.